**Listing an organization's Academy enrollments**

To see the Academy enrollments for an organization, send a GET request to /v1/organizations/academy/enrollments. The response is a `SyncPageCursor` in which every item is a `BetaAcademyEnrollment`. Python code reaches this endpoint through the `enrollments` resource nested under `academy` in the Anthropic SDK's beta organization namespace, so the full call is `client.beta.organization.academy.enrollments.list(**params)`.

```python
# client: an SDK client; params: request parameters
academy = client.beta.organization.academy
result = academy.enrollments.list(**params)  # SyncPageCursor[BetaAcademyEnrollment]
```